The Deid plugin for Claude, from roselabs, lists two included components whose names differ only in capitalization. The first, Deid, runs on the user's computer. The second, written in lowercase as deid, is for working on a document that holds personal information through the Deid application. The plugin as a whole requires that application on a Mac.